**Single-shot `query()` throws after an error result (Claude Agent SDK)**

A single-shot `query()` in the Claude Agent SDK first yields an error result and then throws in TypeScript or raises in Python. Wrap the message loop in `try/catch` or `try/except` for that reason. If the failure came as an error result, such as `error_max_structured_output_retries`, your subtype branches have already run when the handler is reached. Connection or process failures yield no result message.

```typescript
import { query } from "@anthropic-ai/claude-agent-sdk";

const schema = { type: "object", properties: { name: { type: "string" } }, required: ["name"] };

try {
  for await (const msg of query({
    prompt: "Extract contact info from the document",
    options: { outputFormat: { type: "json_schema", schema } }
  })) {
    if (msg.type === "result") console.log(msg.subtype);
  }
} catch (error) {
  console.log(`Session ended with an error: ${error}`);
}
```